A one-time log message saying that an API key shadows profile or federation auto-discovery can appear in a Python program that uses the Anthropic SDK with `ANTHROPIC_API_KEY` set. Nothing is broken: the notice is the expected result of setting a key. To keep it out of the output, the MongoDB Atlas cookbook for Claude Managed Agents sets the level to `logging.ERROR` before creating the client, on the logger named `anthropic.lib.credentials._auth`.

```python
import logging
from anthropic import Anthropic

logging.getLogger("anthropic.lib.credentials._auth").setLevel(logging.ERROR)
client = Anthropic()
```